An engineer maintaining a chess-puzzle explainer on Claude Opus 4.5 sets by hand how many tokens the model may spend reasoning before it answers. A colleague on a newer model sets no such number and asks why their code differs.

The two models think in different modes. Claude Opus 4.5 uses extended thinking, the manual mode of earlier models in which the developer supplies `budget_tokens`. Its effort parameter defaults to `high` on the Claude API. The current lineup (Claude Fable 5.2, Opus 5.6, Sonnet 5.6 and Haiku 5.5) uses adaptive thinking: the model itself decides how much to think, and effort steers that decision. Since Opus 4.5 is deprecated, moving to its recommended replacement, Claude Opus 5.6, means switching to always-on adaptive thinking with a default effort of `medium`.